Twelve tools make up what Claude gains from one macroeconomic data plugin in the Claude marketplace. Six are fetch tools: `fetch_all_vintages`, `fetch_entities`, `fetch_nth_release`, `fetch_observation_history`, `fetch_series` and `fetch_vintage_series`. Another three start with "get", namely `get_attribute_information`, `get_instructions` and `get_revision_info`. The remaining three are `list_attribute_values`, `search_entities` and `suggest_search_phrase`. This set is the tool list published for Macrobond Assist.